Before her design agency's team adds anything new to Claude, the operations lead writes up a short note on what each addition provides. A designer has asked for the plugin that works with the agency's Magic Patterns designs, and she needs the exact list of what comes with it.

The Claude marketplace page for the Magic Patterns plugin, at claude.com/marketplace/plugins/magic-patterns, lists three tools, meaning the named operations that the plugin makes available in Claude:

```
get_design
read_files
update_design
```

Her note can record those three names exactly: `get_design`, `read_files` and `update_design`. They belong to a plugin whose stated purpose is to let users discuss and iterate on Magic Patterns designs directly from Claude. She can also record what the plugin connects to, since the listing describes Magic Patterns as an AI agent specialized in frontend design.